Encoded and symlink-based escapes slip past a check that only looks for two dots, such as `String.includes("..")`. A local MCP server that joins a path parameter to a root directory needs a stronger test: resolve the full path first, then confirm that it is still contained in the root. Skipping this step leaves the server open to path traversal, which `local-security.md`, the security reference of Anthropic's `build-mcpb` skill in the `mcp-server-dev` plugin, ranks as the #1 bug in local MCP servers.